**Q: I'm scripting a six-month cost trend from the Claude Enterprise Analytics API. Can I pull it in one call, and what can I slice by?**

One call won't do it. Each request can span at most 31 days, so split the period into several windows. Every window must start within the last 365 days and no earlier than January 1, 2026.

Within those limits, the API gives programmatic access to usage and cost trends broken down by product, model, RBAC (role-based access control) group, context window, region, or service tier (standard vs. fast). It also returns ranked lists of users by tokens used or dollars spent.